**Q: I've built Slack bots, so awaiting a long agent turn in the handler looks like a bug to me. Shouldn't `src/bot.ts` in the Chat SDK × Managed Agents quickstart return immediately and post later?**

Not on the web adapter. There the reply travels on the response stream that the adapter holds open until the handler returns, so returning early closes the only channel the reply can use. For that reason `src/bot.ts` awaits the turn instead of firing and forgetting.

Your instinct fits other surfaces. The Chat SDK's Slack and WhatsApp adapters need the opposite pattern: acknowledge the platform webhook within seconds, then post the reply through the platform's API later.